**My script treats any missing setting as disabled, and it now reports Smart Reports attribution as off for several of our orgs. Can I trust that?**

No, that default gives wrong results for this setting. The Anthropic Compliance API endpoint `GET /v1/compliance/organizations/{organization_id}/settings` can omit `smart_reports_attribution_enabled` when the API key was not created in the organization you requested. Its absence does not mean the setting is off.

This matters when one key queries several organizations in its hierarchy: for the organizations where the key wasn't created, the entry can be left out of `settings`. Change the script to record a missing `smart_reports_attribution_enabled` as unknown, and report it as off only when the response contains the entry and says so.